An IT administrator at a retail chain has been asked by the merchandising team to add a Claude plugin for analysing their Vazen retail data. Before agreeing, he wants to know what comes in the package and which address it talks to.

The plugin is Ask Vazen, and its Claude marketplace listing shows two items under "What's included". The first is a connector named Vazen, which connects to mcp.vazen.com; that is the address he was asking about. The second is a skill named present-retail-data, which sets how retail figures are presented. His note back to the team can therefore list exactly those two parts: the Vazen connector pointing at mcp.vazen.com, and the present-retail-data skill.